**Q: I thought people needed a Claude account to look at a Claude Code artifact. My client doesn't have one, so am I stuck with screenshots?**

Screenshots aren't the only option. An artifact is a live web page that Claude Code publishes to claude.ai, and sharing it publicly gives you a link that anyone on the internet can open with no claude.ai sign-in. The sign-in you're thinking of applies to sharing within an organization. To share, open the artifact in your browser and use the **Share** control in the page header.

On Team and Enterprise plans, an Owner controls public sharing, so the choice may not be yours alone. Remember too that anyone holding the public link can open it, not only your client.